**Q: I was going to leave prompt caching until after launch as a later optimization. Our Claude agent will see heavy traffic. Is that sensible?**

Move it up. For a high-volume agent on the Claude API, enable prompt caching on your tool definitions from the start. Prompt caching stores a stable prefix, such as your tool definitions, so later requests reuse it at a lower token cost.

The upfront price is small: a cache write carries a 25 percent markup over base input pricing, and that markup pays back on the second request that hits the cache. With heavy traffic and stable definitions, you pass that point early. The price of a cache read differs by model, so check the rate for yours when estimating savings.